A dog-walking app needs a button that exports today's walks as a CSV file. The solo developer hands the job to an agent running Claude Opus 4.5 and gets back four new files, an exporter base class, and options for formats the app never uses.

That result matches a known tendency of Claude Opus 4.5 and Claude Opus 4.6. Both models can overengineer in three ways: creating extra files, adding unnecessary abstractions, and building in flexibility that wasn't requested. The remedy is in the prompt. When you see this behavior, add specific guidance to keep solutions minimal. Anthropic's sample prompt for the purpose begins:

```text
Avoid over-engineering. Only make changes that are directly requested or clearly
necessary. Keep solutions simple and focused:
```

Its later rules cover scope, documentation, defensive coding, and abstractions. For this app, the guidance points Claude toward a single export path in the one requested format.